Seven kinds of tool can be connected for support work: a support platform, a CRM, a knowledge base, a project tracker, chat, email and cloud storage. In plugin files, each kind is written as a stand-in for the tool the user actually connects. The stand-ins are `~~support platform`, `~~CRM`, `~~knowledge base`, `~~project tracker`, `~~chat`, `~~email` and `~~cloud storage`. These seven connector categories and their placeholders belong to the Customer Support plugin, which Anthropic publishes in its knowledge-work-plugins repository on GitHub.